tax-prep is a skill in Anthropic's small-business plugin, published in the GitHub repository anthropics/knowledge-work-plugins. It prepares tax materials by running two other skills as a two-link chain. The first link, month-end-prep, confirms that the books are closed and reconciled. The second, tax-season-organizer, works from those closed numbers to calculate the quarterly estimated payment or to build the year-end 1099-NEC list and the accountant packet.